A small agency's office administrator is forwarded a screenshot from a developer: Claude didn't review a pull request, and its comment says the organization "has no extra usage available to pay for this review". She has to work out whom to ask and for what.

The comment comes from Code Review, the Claude Code feature that reviews pull requests, and it begins with "⚠️ Code review skipped". This wording has two possible causes: the organization's usage credits balance is empty, or the organization's overall monthly spend limit was reached. The person to ask is an Owner, who can add usage credits or raise that limit. When the budget is back, a developer with write access comments `@claude review` on the pull request to get the skipped review.